**The sentence is the smallest citable unit of raw text**

When Claude cites raw text through the Claude API, it never points to a lone phrase or half a sentence. One sentence is the minimum, while several sentences may be grouped into one citation. The developer does not split the text by hand, because sentence chunking happens automatically for each document supplied, whether there is one or many. This is how the citations feature treats the plain text document type; the feature runs on `claude-sonnet-5-5` and every other current Claude model.